**I assumed the asset class condition in rules.json could be passed to upsertRule unchanged in the tres-erp-rule-suggestions skill. Is that right?**

No, it is renamed and filled out first. The tres-erp-rule-suggestions skill in the TRES Finance plugin keeps draft accounting rules in `rules.json`, and when it converts one for `upsertRule`, `conditions.asset_class` turns into `filters.assetClassNames`. Each entry gains three values looked up in `erp.assetClassNames`: an `id`, a `symbol` and an `isVerified` flag. The `id` joins the asset class name to its verification state, as either `Name#verified` or `Name#unverified`. A finished entry looks like this:

```json
"assetClassNames": [{"id": "Ethereum#verified", "name": "Ethereum", "symbol": "ETH", "isVerified": true, "assetClassId": null}]
```

In that example, `Ethereum#verified` is the identifier, `ETH` the symbol and `true` the verification flag.